Trimming input on the Claude API does not always save money. Mounting a table with the Files API plus code execution only adds tokens when there is nothing to extract or compute. Putting a rules document behind a tool is the wrong move if the eval shows misses on cases that hinge on rules the model now has to look for. Such limits are why every input-reduction technique under progressive disclosure (send what is needed, fetch the remainder) comes with conditions for skipping it.